**Q: We're drafting a drug trial protocol with Anthropic's clinical-trial-protocol skill. Which events does it flag for extra monitoring on the drug and biologic side?**

The clinical-trial-protocol skill in anthropics/healthcare calls these "events of special interest": intervention-specific events that require special monitoring, covered in subsection 8.3.8. For drugs and biologics it lists five groups:

- Infusion reactions: hypersensitivity and cytokine release syndrome.
- Immune-related adverse events, for immunotherapy: pneumonitis, colitis, hepatitis, endocrinopathies, dermatitis and neuropathies.
- Organ-specific toxicities: cardiotoxicity, nephrotoxicity, hepatotoxicity and neurotoxicity.
- Hypersensitivity reactions: anaphylaxis and severe allergic reactions.
- Tumor lysis syndrome, for oncology interventions.

Every event of special interest is reported to the sponsor within 24 hours. The generated protocol is preliminary and is not medical advice.